**Sending live Zoom audio to a transcription service**

A transcription service such as Deepgram or OpenAI Whisper is given three settings alongside each chunk of live Zoom audio in the Zoom plugin's example:

```javascript
{
  sampleRate: 16000,
  channels: 1,
  format: 'pcm_s16le'
}
```

They match the 16kHz, mono, PCM 16-bit audio that the example receives from Zoom RTMS (Realtime Media Streams). Each chunk is first turned into bytes with `Buffer.from(message.data, 'base64')`. The plugin, which is in Anthropic's knowledge-work-plugins repository, puts both steps in a function called `processAudio`.